**Lecture notes: the moment at which a tool result can be changed**

A tool turn has a fixed order. Claude requests a tool, the tool's function runs, its output is wrapped in a `tool_result` block and appended to the conversation, and the next request carries it to Claude. The SDK tool runner (beta) automates these steps. To add `cache_control`, the field that enables prompt caching on a result, you must know which moment your SDK leaves open.

**While the function runs: Go and Java.** Neither runner currently lets you set `cache_control` on the outer `tool_result` block, so the tool marks the text block it returns. A Go handler does it this way:

```go
return anthropic.BetaToolResultBlockParamContentUnion{
	OfText: &anthropic.BetaTextBlockParam{
		Text:         fmt.Sprintf("Found 3 documents matching: %s", input.Query),
		CacheControl: anthropic.NewBetaCacheControlEphemeralParam(),
	},
}, nil
```

A Java function gives up `BetaToolResultBlockParam.Content.ofString()` and uses `ofBlocks()`:

```java
return BetaToolResultBlockParam.Content.ofBlocks(List.of(
    BetaToolResultBlockParam.Content.Block.ofText(
        BetaTextBlockParam.builder()
            .text(largeResult)
            .cacheControl(BetaCacheControlEphemeral.builder().build())
            .build())));
```

**Between the append and the next request: Ruby.** No hook returns the results, but the runner's message list is within reach:

```ruby
message = runner.next_message
tool_results_message = runner.params[:messages].last
```

Once the first line completes, the automatically added results are that last entry. The window closes when the following request sends them to Claude, so edits belong directly after these lines.

**In your own loop: Rust.** The Rust SDK ships without a tool runner. A Rust application writes the manual tool-use loop, running tools and adjusting their results in its own code before sending them.

**Summary for revision.** Go and Java mark an inner block from within the tool. Ruby edits the `tool_result` block after it has been appended. Rust has no runner to work around.